Budgets are being trimmed, and a chief financial officer must decide whether AI projects survive the review. She wants to see how another company justified continuing. Cox Communications reported a 7x return on its first year of AI investment in Anthropic's case study of June 29, 2026, which covers Cox's work with Claude and Accenture. The number was tracked deliberately: the team of Mark Greatrex, Cox's president, built business cases and then read back the return on investment (ROI). That top-line result, together with the operational gains beneath it, kept Cox investing in AI even as other discretionary work was trimmed. Eric Pace, Cox's Head of AI, described the pitch: "Yes, this sounds expensive, but look at the value it's producing."